**`type`, `weight`, and `arm` in plugin eval grader files**

Grader files under `graders/` in a Claude Code plugin eval case (v2.1.269 or later) are named by their filename without `.md`. Each takes three frontmatter keys plus its type's options. `type` is required. `weight` is the relative weight in the run's score: any positive number, default `1`. `arm` is unset by default; `with-only` excludes the grader from scoring in a two-arm run (plugin versus no-plugin baseline), and `both` forces a grader Claude Code would otherwise exclude to be scored in both arms.

```yaml
---
type: tool_used
tool: Skill
weight: 2
arm: with-only
---
```